**How does my URL policy say "no" when Claude tries to navigate somewhere I don't want?**

It raises `ToolError`. In Claude's SDK browser toolset (beta in Python and TypeScript), a URL policy is a function that checks `navigate` URLs and returns nothing. Import the error from `anthropic.tools` in Python or `@anthropic-ai/sdk/helpers/beta/toolsets` in TypeScript.

```python
from anthropic.tools import ToolError
from anthropic.tools.browser import BetaURLContext


def url_policy(context: BetaURLContext, url: str) -> None:
    if not is_allowed(url):
        raise ToolError(f"blocked: {url} is not on an allowed host")
```

`is_allowed` is your own boolean check. Attach the policy when you build your driver class, as in `MyBrowser(backend, url_policy=url_policy)`. A clicked link or a redirect can still take the browser to loopback, link-local or private addresses, so also intercept requests in the driver and put egress rules on the container.